Splitting every request into three smaller ones has kept a brewery's batch-report agent alive for a month. Anything bigger dies partway through, so the developer stitches the fragments together with a script. The agent's server receives each model reply in one piece.

The script can go once the timeouts are right. On a self-hosted Claude Managed Agents server that doesn't stream, failures limited to long replies call for longer read timeouts. Raise them on the model gateway, the service that relays model calls, and on its proxies, to match `limits.model_call_timeout`. That setting is 20 minutes by default.

First confirm that streaming is really off. That is true only with the `gateway` provider and `inference.gateway.streaming` off, which is the default for the `bedrock-invoke` and `vertex-raw-predict` formats. A server that does stream needs a different fix: turning off buffering in the gateway.